Lena, a help-desk technician at an architecture firm, pushed a Claude Code policy file to a designer's Mac. Most of its keys have no effect, though the JSON is valid. The Mac also carries an MDM configuration profile for Claude Code.

This is the default behavior of Claude Code managed settings. With `managedSourcesBehavior` at `"first-wins"`, Claude Code selects one managed source, meaning one channel of organization policy, by rank and ignores the lower-ranked ones. An MDM policy ranks above `managed-settings.json`, so a profile that delivers valid policy keys is selected over the file.

There is an exception: certain keys are read from every admin source (remote settings, MDM or OS-level policy, and managed settings files), so those can still apply from her file.

Lena can confirm the diagnosis by running `/status` in Claude Code, which shows the source it used and the ones it skipped.